Omni Analytics, a Claude-powered AI analytics platform, names "reliable, consistent data answers" as something its users can get. The explanation given in its Claude Marketplace listing is that humans and agents alike can query, and build on top of, a foundation of logic and context about the organization's data. Omni describes that foundation as both governed and collaborative.